A freelance developer is building a transcription feature for a client and opens the Zoom plugin for Claude, a partner-built plugin in anthropics/knowledge-work-plugins. It holds many skills, and he wants to know which ones his job draws on and which comes first.

The plugin's Scribe Transcription Pipeline use case answers with a skill chain of three entries. The `scribe` skill is primary; it is the one for Zoom AI Services Scribe, the service that turns files into transcripts. The `rest-api` skill is optional and serves as a storage or download source, which matters if he has to fetch Zoom recording files before transcribing them. The `webhooks` skill is also optional and is there for webhook hardening, relevant if he monitors batch jobs through webhook notifications. The skill files are `scribe/SKILL.md`, `rest-api/SKILL.md` and `webhooks/SKILL.md` under the plugin's `skills/` directory.